**Q: Aren't "browser use" and "computer use" just two names for the same Claude tool?**

No, Claude Platform lists them as separate tools, and they operate on different environments. The browser use tool is about webpages: Claude navigates them, reads them and interacts with them, inside your own browser environment. The computer use tool is about a desktop environment, where Claude gets screenshot, mouse and keyboard control.

Choose according to where the work lives. Filling in a web form or reading through a product listing page points to the browser use tool. Driving a desktop application by looking at screenshots, clicking and typing points to the computer use tool.